Encoding the same product photo to base64 and attaching it to request after request is avoidable on the Claude API. The photo can be uploaded a single time, after which each message carries just the `file_id` that the upload returned. That option is missing on Claude Models on Google Cloud (Google managed) and Amazon Bedrock, which are limited to base64 image sources. Where it is available, the service to use for reusable images, or for skipping encoding overhead, is the Files API.